**Before-and-after values for a service account's workspace role**

When a service account's role inside a workspace changes, the Claude Compliance API can report both sides of the change as strings, `previous_value` and `current_value`. They come paired with a `type` that names the changed membership field, and the two possible values are `"workspace_role"` and `"unspecified"`. These objects are listed in an `updates` array, which is optional and therefore not guaranteed on every record. The activity that holds this array in `GET /v1/compliance/activities` is `platform_service_account_workspace_member_updated`.